`1` (Informational) is the only `severity_id` value that Anthropic's mapping assigns when Compliance API Security posture activities become Open Cybersecurity Schema Framework (OCSF) 1.6.0 events. No activity field influences it, so every event carries the same severity. An alert's priority is set elsewhere, in the detection rule that raises the alert.

```json
{
  "severity_id": 1
}
```